**Finding the variable behind each light-button color**

A developer inspecting a white Claude button, from the Claude Platform OAuth beta, can trace every surface to one CSS variable. The `#87867F` edge is stored in `--claude-button-border`. The `#141413` label comes from `--claude-button-text`. The resting `#FFFFFF` background is `--claude-button-fill`, and the `#F5F4ED` seen on hover is `--claude-button-fill-hover`.

```css
border: 1px solid var(--claude-button-border);
background: var(--claude-button-fill);
```

Those two declarations read the variables back. All four values are set by the `.claude-button` rule, which sign-in and Linked billing buttons share.